`GET /api/v2/labels` lists all Confluence labels and accepts a `prefix` param of `global`, `my` or `team`. The confluence-api skill in Anthropic's claude-tag-plugins repository also documents lookups in both directions. A numeric label ID leads to the pages, blog posts or attachments that carry the label, and a page, blog post, space or attachment exposes its own labels at its `/labels` endpoint.

```
GET /api/v2/labels
GET /api/v2/labels/{id}/pages
GET /api/v2/labels/{id}/blogposts
GET /api/v2/labels/{id}/attachments
GET /api/v2/pages/{id}/labels
```